Whether a lookup brings back one result or many, Claude's web search tool counts it as exactly one use, because the fee attaches to the search and not to its results. Failed searches are treated differently: when a search ends in an error, there is no charge for it. To see the search count for a given Claude API request, read `usage.server_tool_use.web_search_requests` in the response, as in this excerpt:

```json
"server_tool_use": {
  "web_search_requests": 1
}
```